**Group settings write succeeded, nothing changed for anyone**

We're in `organization` mode. I posted Claude Code managed settings for an RBAC Group, the call went through, and not one member sees a difference. Bug?

**Answer:** That's the expected result. While an organization is in `organization` mode, a write to `POST /v1/organizations/claude_code/managed_settings/rbac_groups/{rbac_group_id}` alters no member's settings. Members can be affected only after the organization moves to `rbac_groups` mode. Take care before switching: once a group has settings, the switch stops copying the organization settings into the default settings, so set the defaults first if members outside the ordered groups should receive settings. All of this is in the Claude Code Managed Settings API, which is in beta and open only to Claude Enterprise organizations.